Collecting every access rule that an organization-owned plugin holds takes a plain `for` loop in Python, with no manual paging. Results arrive most recently created first and can be narrowed to `organization` or `rbac_group` with `target_type`. Seeing only group entries in an unfiltered result means the plugin has no organization-wide setting and inherits its marketplace's default. The Claude Enterprise Plugins API endpoint is `GET /v1/organizations/plugins/{plugin_id}/installation_settings` (scope `read:plugins`), exposed as `installation_settings.list`:

```python
plugin_id = "plugin_01Hq3vX8kZcN2mB7pR4tY9wL"

for setting in client.organization.plugins.installation_settings.list(plugin_id):
    print(setting.installation_preference)
```